**Which permission should I tick on a fine-grained GitHub token for a repo I'm mounting in Claude Managed Agents?**

Pick the level by what the agent has to do. The token goes in the `authorization_token` field of the `github_repository` session resource, and for fine-grained Personal Access Tokens (PATs) two levels apply. `Contents: Read` allows cloning only, which fits an agent that just examines the code. `Contents: Read and write` is the level for pushing changes and creating pull requests. The write-level token isn't enough for pull requests by itself, though. The `github_repository` resource provides filesystem and git access only, so generating a PR in Claude Managed Agents also takes GitHub MCP server access.